**The `owner=helm,name=cma` selector in a chart reinstall**

`owner=helm,name=cma` selects Helm's history for the release `cma`, which is deleted when the self-hosted Claude Managed Agents sandbox chart is reinstalled after GKE removes the Agent Sandbox `v1alpha1` API. Work from the top directory of the server's release archive:

```bash
kubectl -n cma delete sandboxtemplates,sandboxwarmpools --all
kubectl -n cma delete secret -l owner=helm,name=cma
helm install cma kubernetes/chart --namespace cma -f cma-values.yaml --wait
kubectl -n cma rollout restart deployment
```

Substitute the environment's namespace, values files, `--set` options, and Helm release, remembering that the release also appears in `name=cma`. On Helm 4, an install that originally came from the archive's Kustomize overlay needs `--server-side=false` on `helm install`.